A new associate has been asked to prepare the technology portion of the fund's portfolio review. She wants to know the whole sequence before starting, so she can tell her boss what will arrive at the end.

The `ai-readiness` skill from the private-equity plugin in Anthropic's anthropics/financial-services repository runs in five steps. First, it connects to portfolio data. Second, it runs a per-company scan, which decides whether each company is ready and finds its best openings for AI. Third, it ranks those opportunities across the whole portfolio. Fourth, it finds the replays, meaning one successful play that can run at several companies. Fifth, it produces a one-page output for the operating partner, structured for a portfolio review. She can promise a single page as the deliverable.